Suppose a checking account and a credit card were both linked to Claude through one bank login, and you want Claude to stop reading them. One action covers both, and it cannot target just one, because Personal Finance (beta, US only, Pro, Max and Ultra plans) doesn't let you unlink an individual account. Claude's past replies stay in your chats afterward, and any artifacts or shared links keep their content until you remove them. You may link the bank again in the future. That action is unlinking the bank; on the last remaining bank, it also irreversibly resets your dashboard.